**Saving a frequently sent request on an MCP server**

*Q: Every week someone on my team types the same room request to Claude, and half the time they forget the hour. Can our MCP server fix that?*

Yes, add a prompt, which is MCP's name for a saved message. Store the text, for example "Book a room for our team meeting next Monday at 10 a.m.", and people in Claude Code or the Claude app pick it from a menu instead of retyping it, so nobody leaves out a detail. The prompt doesn't book anything itself. After it is sent, Claude calls the tools the request needs, such as `find_available_rooms` and `book_room` on a room booking server.